How many tokens is the weather-alert agent using, and what exactly did it pass to its last tool? A developer at a sailing club's app can see the conversation in his terminal but wants these specifics, and he was about to dump raw events to a file to find them.

He is using `ant beta:sessions connect`, the beta `ant` CLI command that attaches an interactive terminal to a Claude Managed Agents session. It has a detail view containing tool inputs and results, token usage and status events. Ctrl+O toggles it, so one press expands the detail and another hides it.

For a debugging run where the detail is wanted from the first screen, a flag starts the view expanded:

```sh
ant beta:sessions connect <session-id> --verbose
ant beta:sessions connect <session-id> -v    # short form
```